If your shell exports a provider variable like `CLAUDE_CODE_USE_VERTEX` and you want Claude Code to cancel it, set that variable to an empty string in a settings file:

```json
{ "env": { "CLAUDE_CODE_USE_VERTEX": "" } }
```

The `env` setting generally beats the shell: its value replaces an exported variable of the same name. Among several settings files, the one with the highest precedence decides. Some variables are exceptions, because Claude Code ignores them in `env`.